An engineer at a logistics firm was deciding which Claude model family should sort incoming shipping emails. His old planning notes kept a separate column of traffic caps for each family, and he wondered whether he still had to compare them. Since the Claude API rate limit change that Anthropic announced on June 26, 2026, Claude Sonnet and Claude Haiku get the same rate limits as Claude Opus at every usage tier. Rate limits cap how much an organization can use the API, and the usage tier is the level the organization holds: Start, Build, or Scale. Whichever of the three his firm is on, the limits for Sonnet and Haiku match those for Opus, so his three columns now hold identical figures. The Claude Console shows the firm's tier and its current limits.